An agency maintains small Claude integrations for a dozen restaurants, each pinned to whichever model was current when it shipped. A client asks for instant menu-allergen labels with no reasoning pause, and the developer needs to know which pinned models can do that.

Turning off thinking, so that Claude answers with no reasoning first, is a Messages API feature supported on these models:

- `claude-opus-5`
- `claude-sonnet-5-5`
- `claude-sonnet-5`
- `claude-haiku-5-5`
- `claude-haiku-4-5-20251001`
- `claude-opus-4-8`
- `claude-opus-4-7`
- `claude-opus-4-6`
- `claude-sonnet-4-6`
- `claude-opus-4-5-20251101`

Claude Sonnet 5.6 isn't on the list, because it always thinks. The `thinking.type` value also differs by model: Claude Sonnet 5.5 takes `between_tools`, while Claude Haiku 5.5 and Claude Opus 5 take `disabled`, all three at `high` effort or lower. For any other listed model, the developer reads `capabilities.thinking.types` from the Models API before sending a request.